**`GET /v1/messages/batches/{message_batch_id}`**

`GET /v1/messages/batches/{message_batch_id}` retrieves one Message Batch in the Claude API's beta Message Batches API, with the batch identified by the `message_batch_id` path segment. The endpoint is idempotent, and it can be used to poll for the completion of a Message Batch. Its response includes a `results_url` field, and the batch's results are accessed by making a request to that URL.

```
GET /v1/messages/batches/{message_batch_id}
```